Availability of Claude Opus 5.6 spans six platforms:

1. Claude API
2. Amazon Bedrock (bedrock-runtime)
3. Claude Platform on AWS
4. Claude Models on Google Cloud (Google managed)
5. Claude Models on Google Cloud (Anthropic managed)
6. Microsoft Foundry

Microsoft Foundry comes with a hosting condition. There, Claude Opus 5.6 requires the **Hosted on Anthropic** hosting option and can't be used under a different one.